# Decision guide: where to run the upstream server behind an MCP tunnel

The upstream is the private MCP server that an Anthropic MCP tunnel forwards requests to. In the Docker Compose setup driven by the `/create-docker-mcp-tunnel` command from the mcp-tunnels plugin, the proxy container (mcp-proxy) must be able to reach it, and by default it must resolve to an RFC1918 private address (`10/8`, `172.16/12`, `192.168/16`) as protection against SSRF. Two errors trace back to where the server runs.

**Do you see `IP validation failed: <ip> is not a private address`?** The upstream resolves outside RFC1918 space, for instance to `127.0.0.1` or to a public IP. There are two ways forward:

- Run the upstream as a Compose service on the proxy's network.
- Set `upstream.allowed_ips` deliberately and narrowly. The command warns against `0.0.0.0/0` outside local testing.

**Do you see `dial tcp ...: connect: connection refused` for `host.docker.internal`?** Rootless Docker can't reach the host's network namespace. Move the MCP server from a host process into a Compose service.

**Did you change the proxy config to apply either fix?** A new route target or an `upstream.allowed_ips` setting is a config change, and mcp-proxy does not pick up `config.yaml` edits while running. It reloads only `tls.cert_file`. Apply the change with:

```bash
docker compose restart mcp-proxy
```

A plain `docker compose up -d` won't recreate the proxy on a file-content change.

Running the server as a Compose service is the one remedy that the command lists for both errors.